The beta for asking Claude from inside an artifact, which Anthropic announced on November 30, 2026 for Claude's Artifacts feature, saves each edit as a new version of the artifact. A user who types a change request through the Claude icon in the artifact's corner gets the result as its own version and can reverse that edit with Undo.